`CLAUDE_CODE_SHOW_HIDDEN_CHARACTERS` controls a display change made in Claude Code 2.1.353. That release of Anthropic's agentic coding tool changed invisible characters to show as `U+` codes, except on third-party providers. Text copied from Claude Code includes those codes. Setting the variable to zero turns the behavior off:

```bash
CLAUDE_CODE_SHOW_HIDDEN_CHARACTERS=0
```